A team lead wants her developers' AI coding agents to help add interactive screens to the company's MCP server. Some developers use Claude Code and some use other agents, and each person has been pasting SDK notes into prompts by hand.

The MCP Apps skills are a ready-made alternative. They guide an AI coding agent through the development of an MCP App, which is interactive UI that an MCP server renders inside a Claude conversation. The skills are published in the `plugins/mcp-apps` folder of the modelcontextprotocol/ext-apps repository on GitHub. They work in any agent that supports the Agent Skills standard, and Claude Code is one such agent. For the developers on other tools, the thing to confirm is that their agent supports Agent Skills.